A teacher at a small school has one prep period and no appetite for cutting out five sets of cards for a single activity. She asks whether a generated lesson will bury her in extras.

The `k12-lesson-plan-creation` skill, one of the Claude for Teachers skills in anthropics/k12-teacher-skills, keeps lessons light on materials. The default kit is what every classroom has (board, projector, paper) plus the pages the lesson ships. A separate printable or manipulative earns its place only when the activity genuinely needs it, and the skill's output contract notes that the same thinking work on the worksheet usually serves. When a printable such as cards, mats or a template does earn its place, it ships with the package in the form that serves it best. Equipment that a classroom already owns is simply listed.